**Q: Our team keeps hitting the same kinds of bugs. Could a Claude-based reviewer learn those and work on our GitHub pull requests?**

Yes. A code review assistant built with Claude's memory tool (`memory_20250818`) and context editing can learn debugging patterns from past reviews, recognize similar bugs in future sessions, and build code quality knowledge specific to your team. The two features split the work. Memory, which lets Claude save notes as files under `/memories`, handles the pattern learning. Context editing, which manages context automatically, handles long reviews. For GitHub PR reviews, integrate the assistant with claude-code-action. The Claude Cookbook notebook "Memory & context management with Claude Sonnet 4.6" (May 22, 2025) demonstrates this assistant and lists Claude Opus 4.1 and Claude Sonnet 4.6 as supported for its use cases.